**Q: Claude Code through the Anthropic API: is stored data encrypted? Can I avoid server-side storage entirely?**

Yes on both counts, with a condition on the second. How Claude Code data is encrypted at rest depends on which model provider you use. With the Anthropic API, data is protected by infrastructure-level disk encryption using AES-256.

To have no server-side persistence at all, enable Zero Data Retention (ZDR). For Claude Code, ZDR is available to qualified accounts on Claude for Enterprise. It is not part of the standard Enterprise plan; your account team turns it on per organization after confirming eligibility. Other providers, such as Amazon Bedrock or Microsoft Foundry, handle encryption at rest their own way.